**A checklist before dropping summarized messages**

Just before an application removes old messages in favor of a summary from Claude, it can scan them for material that upcoming turns rely on. A product photo, an attached spec document, a `container_upload` block or a fetched URL in that range will not survive the swap. Whatever is still needed gets restated or re-uploaded in a later turn. This loss of images, documents, `container_upload` blocks and fetched URLs is a limit of on-demand compaction, the beta feature on select models behind the `compact-2026-09-04` header.